# Frequently asked questions: model ID prefixes for Claude on Amazon Bedrock

**What does the first part of an ID like `global.anthropic.claude-opus-4-6-v1` mean?**
The prefix picks one of two endpoint types on Bedrock's `bedrock-runtime` endpoint. `global` selects the global endpoint, which routes dynamically for maximum availability. Any other prefix selects a regional endpoint, which guarantees that data is routed through specific geographic regions. Regional prefixes are named for their geography: `au` is Australia and `jp` is Japan.

**Does every Claude model accept every prefix?**
No. The endpoint types on offer differ from model to model, so check your model before picking a prefix.

**Which one should I start with?**
Global is the recommended choice when data residency is flexible. It sends each request to a region that has capacity, gives the highest availability and uptime, and adds nothing to the price.

**When is a regional endpoint necessary?**
Regional endpoints, also labeled CRIS, are required for data residency and compliance requirements. On Claude 4.5 and later models outside AWS GovCloud, they cost 10 percent more than global endpoints.

**How do I select the global endpoint in Python?**
Put `global.` in front of the base model ID:

```python
from anthropic import AnthropicBedrock

client = AnthropicBedrock(aws_region="us-west-2")

message = client.messages.create(
    model="global.anthropic.claude-opus-4-6-v1",
    max_tokens=256,
    messages=[{"role": "user", "content": "Hello, world"}],
)
```

**Which SDK version does that example need?**
Install it with `pip install -U "anthropic[bedrock]<2"`. The latest SDK sends API version `2026-10-21` by default. Models numbered 4.6 or lower, including Claude Opus 4.6, don't support that version on Bedrock, and a request that sends it to them can return a 400 error.